Gideon distributes his insurance company's list of permitted project folders from a central console. The folder entries are right and the Linux packages are in place, yet developers who work in WSL on their Windows PCs still can't open a Code session in Claude Desktop.

Two things remain to check for WSL sessions under `allowedWorkspaceFolders`. The first is machine policy. If a bootstrap server or the Enterprise Admin Console sent the list, as in Gideon's case, machine policy (`HKLM`) must set `disableWslSessions` to `false`, as on a device with a profile or policy.

The second is the app version. Before Claude Desktop 19.28495.1, Claude Desktop refuses every WSL session while `allowedWorkspaceFolders` is set. Gideon brings the PCs to 19.28495.1 or later and sets `disableWslSessions` to `false` in `HKLM` on each of them.